# Self-test: predict what the API does

Each item describes a moment in a multiagent session of Claude Managed Agents (beta), where every agent has a session thread and the session-level stream is the primary thread. Code is Python.

**1. A subagent's thread waits for tool permission with a `stop_reason` of `requires_action`. You run this. Does it succeed?**

```python
archived = client.beta.sessions.threads.archive(thread.id, session_id=session.id)
```

Yes. Archiving requires `idle`, and a thread waiting on `requires_action` is treated as idle. The returned object has `status` and `archived_at`.

**2. Same call, but the thread is running.**

It does not succeed. Stop the thread by name, then call `archive`:

```python
client.beta.sessions.events.send(
    session.id,
    events=[{"type": "user.interrupt", "session_thread_id": thread.id}],
)
```

**3. You see `session.thread_status_idle`. Has the thread ended?**

No. Idle means that the agent awaits input, and `stop_reason` gives the cause. `session.thread_status_running` marks the start of activity. The event that says a thread takes no further input is `session.thread_status_terminated`, which follows such things as archiving, an unrecoverable error or the close of an advisor's consultation.

**4. The primary thread's agent delegates a task. Which event shows it on the child's stream?**

`agent.thread_message_received`, because direction is named from the viewpoint of the stream's own thread. The primary stream shows the same task as `agent.thread_message_sent`, with `to_session_thread_id`, `to_agent_name` and `content`.

**5. A thread created by a workflow run (a server-run program written by the primary thread's agent) finishes. Which event contains its result?**

None. Its `session.thread_status_terminated` event on the primary stream tells you that it is done, and the value it returned to the workflow goes unrecorded in events.